**`unsupported_request_behavior` set to `continue_unthreaded`**

`unsupported_request_behavior` (Python; `unsupportedRequestBehavior` in TypeScript) is an option given when creating the SDK thread helper for message threads, a Claude API beta enabled by `message-threads-2026-08-12`. It matters when a continue request still returns a 404 right after a replay, meaning a new create request with the full conversation. The API might be unable to store that conversation, for example a very large one. With the value `continue_unthreaded`, the helper sends it without `thread`. Otherwise, the helper replays on every turn.